**Those long `signature` strings bloat my request logs. Can I truncate them, or drop the thinking blocks, in captures for diagnosing lost reasoning?**

Keep both intact. In a capture made for preserved-thinking diagnosis, assistant turns need their `thinking` blocks and `signature` values exactly as the Claude API returned them. On models with preserved thinking, such as Claude Opus 5.5 and Claude Haiku 5.5, the signature records the conversation that produced the block (the top-level `system` prompt, the set of `tools` and every earlier message) along with the model. The API recomputes that record from what you send and requires a match. A request whose thinking blocks were stripped gives the check nothing to test, so a pair of such requests proves nothing about preserved thinking.